The maker of a math tutoring site pastes "work it out carefully first" into every prompt, hoping for reasoning before the final answer. The site runs on an earlier Claude model that has no adaptive thinking.

Extended thinking on the Claude Messages API covers this case. It is a special form of thinking for earlier models: each request carries a token budget in `budget_tokens`, and Claude reasons against that budget before it begins the answer. A request to Claude Haiku 4.5 can carry this setting:

```python
thinking={"type": "enabled", "budget_tokens": 10000}
```

Its purpose is narrow. The setting is deprecated, and a developer needs it only to get thinking out of a model lacking adaptive thinking. Claude 4.7 and later models reject it with a 400 error.